Kwame maintains an automated workflow for a property management firm, and his manager has asked him to make each run cheaper. He needs a short list of things to try.

Anthropic's on-demand webinar "Building with the Claude 5.5 Family" presents three ways to lower cost per task, the cost of completing one piece of work. The first is effort levels, which allow a model to run at lower or higher effort. The second is prompt caching. The third is orchestration, an arrangement that splits the work between two models: Claude Opus 5.5 plans and Claude Sonnet 5.5 executes. In that split, the execution falls to the model that Anthropic describes as the faster, lower-cost complement to Opus 5.5. Anthropic's Applied AI team covers these three methods in the practical part of the session, which Kwame can watch on demand.